**Context needed before drafting Sections 8-11**

Study design, endpoints, population and the Schedule of Activities are the points Claude is asked to understand in particular before it drafts the operational, assessment and statistical parts of a protocol, Sections 8-11. That context comes from two earlier files: `waypoints/02_protocol_foundation.md` (Sections 1-5) and `waypoints/03_protocol_intervention.md` (Sections 6-7). Claude reads the protocol template as well, concentrating on its Sections 8-11. This preparation is part of Step 4, Clinical Protocol Operations and Statistics, in the clinical-trial-protocol skill of anthropics/life-sciences.